**Telling clients about a result's shape and meaning**

Two pieces of information help a client of a Model Context Protocol (MCP) server handle a tool's data: the structure that will arrive and the meaning of each field. The meaning comes from short text such as "Latitude the forecast is for", attached to a field as its `description` for anyone reading the schema. The structure comes from the schema that contains those descriptions, which the Ruby MCP SDK declares with `output_schema`.

```ruby
output_schema(
  type: "object",
  properties: {
    latitude: { type: "number", description: "Latitude the forecast is for" },
    longitude: { type: "number", description: "Longitude the forecast is for" }
  },
  required: ["latitude", "longitude"]
)
```